**Letting users ask a complex slash command for help**

When a Claude Code slash command grows complex, its users can be given a way to read instructions from the command itself. One approach places a check ahead of the normal logic, accepting `help`, `--help` or `-h` as the first argument:

```markdown
if [ "$1" = "help" ] || [ "$1" = "--help" ] || [ "$1" = "-h" ]; then
```

Any of the three causes the help text to be shown, followed by an exit before ordinary processing begins. Anthropic's plugin-dev plugin, in the claude-plugins-official repository, recommends this design under the heading "Built-in Help Command" in `documentation-patterns.md`, a reference of its command-development skill.